A quality lead at an assessment publisher needs a way to tell whether a model's marks can be trusted, and he wants a yardstick that experts have checked. Pratham faced that need when evaluating its Anytime Testing Machine, the Claude-based practice assessment system. Sravana Chandra, AI Lead at Pratham, explained the method: "We implemented an LLM-as-a-judge framework, benchmarking model evaluations against internally developed golden datasets that were manually validated by subject matter experts." In an LLM-as-a-judge framework, a large language model does the evaluating. The golden datasets were the reference for those evaluations: Pratham developed them internally, and subject matter experts validated them by hand. Earlier, Pratham had no structured way to measure accuracy against curriculum standards.